**My `inMeetingServiceListener` callbacks in the Zoom Meeting SDK Web never run. What should I look at?**

The Meeting SDK Web troubleshooting guide in the partner-built Zoom plugin (in the anthropics/knowledge-work-plugins repository) lists three causes. First, the listener may have been registered too late. Registering before or after `init` both work, provided the SDK is ready. Second, the event name may be wrong, since names are case-sensitive. Third, the meeting may not be fully joined yet, so expect events only once the `ZoomMtg.join()` success callback has run.

```javascript
ZoomMtg.inMeetingServiceListener('onUserJoin', callback);

ZoomMtg.join({
  success: () => {
    // Now events will fire
  }
});
```